Okta provisioned the new warehouse planners in Claude, but none of them can log in. Fatima, the logistics company's identity engineer, is on an Enterprise plan and uses both SAML for sign-in and SCIM, which has Okta provision people automatically (Enterprise plans and eligible Console organizations only).

A common cause is an email mismatch. In the Okta app for Claude, SCIM and SAML must use the same Okta field for email, and trouble starts when SCIM uses `user.login` while SAML uses `user.email`.

Fatima opens the app's provisioning settings and goes to **Attribute Mappings → To App**. The email attribute there points to `user.login`, so she changes it to `user.email` to match the SAML assertion. The Help Center article "Okta SSO/SCIM email mismatch" covers this login problem further.